# Troubleshooting: behavior that changed after upgrading the Claude Agent SDK for TypeScript

**Claude Code no longer sees inherited environment variables.**
This appears when an application moves from 0.2.111 to 0.2.113 or later and passes a partial `options.env`. In 0.2.111, `env` was layered on top of the inherited `process.env`. Version 0.2.113 reverted that in a breaking change, so whatever you pass becomes a replacement for `process.env` in the CLI subprocess, the Claude Code process that the SDK spawns. Spread the parent environment yourself:

```ts
const options = { env: { ...process.env, MY_VAR: "x" } };
```

**`query()` emits an error result and exits when the sandbox is on.**
Check whether the sandbox dependencies are installed. Version 0.2.91 changed the `sandbox` option so that passing `enabled: true` makes `failIfUnavailable` default to `true`. Earlier versions silently ran unsandboxed when dependencies were missing. Either supply the dependencies or allow graceful degradation explicitly:

```ts
const options = { sandbox: { enabled: true, failIfUnavailable: false } };
```

The second route gives up the guarantee that the run stops when sandboxing is unavailable.

**`session_state_changed` events stopped arriving.**
They became opt-in with 0.2.83. Set `CLAUDE_CODE_EMIT_SESSION_STATE_EVENTS=1` to receive them again. If you set the variable through `options.env` on 0.2.113 or later, keep the `...process.env` spread shown above.

**Opus 4.7 cannot be used on an old install.**
Opus 4.7 became available in 0.2.111, and the release note said that this SDK version was required to use it. An application pinned to an earlier version has to upgrade first.